A response that contains text, calls no tool and ends the turn is normal even while a slow job is unfinished. On the Claude Messages API with async tools (calls first answered with `status: "running"` and finished later), Claude may give the user a progress report or answer a question and then stop. Your tool loop should stay alive and deliver the job's result afterward. Claude has two ways to pause during a running call: ending its turn like this, or calling the wait tool, `wait`.